A memory file that is absent from the `/context` output in Claude Code isn't always misconfigured. Some instruction files are not read when the session begins and are loaded only on demand, so the context window breakdown omits them. This is how Claude Code treats a `CLAUDE.md` that sits in a subdirectory, which makes the file's location the thing to check.